**Auto mode's safety classifiers in the Browser pane**

Auto mode's safety classifiers review Claude's write actions, such as typing, on external pages in the Browser pane, the tabbed browser of Claude Desktop's Code tab. They do this when auto mode is available for the session. The review applies in every permission mode, so Auto doesn't have to be the selected mode. One exception exists: Claude Code v2.1.345 or later can skip the review in Bypass permissions mode. An action that the classifiers flag is blocked, or needs your approval after repeated blocks.